A systems administrator at an architecture firm has been told to point the firm's Claude Desktop at Anthropic's offering on AWS. He has the configuration open and needs to know which value goes in the field.

For Claude Platform on AWS, the value is `anthropicAws`, and it belongs in the `inferenceProvider` setting:

```
inferenceProvider: anthropicAws
```

This works for organizations that run Claude Desktop on third-party (3P), where model inference is routed through a provider the organization configures, and `inferenceProvider` is how that provider gets named. Anthropic's changelog listed Claude Platform on AWS as a new choice on December 10, 2026, available starting in Claude Desktop version 19.9903.0. Before he makes the change, the administrator confirms that the firm's desktops are on that version or a later one.